A developer who is starting a new integration for Claude usage and cost reporting has a recommended choice: the API with more grouping and filtering dimensions, named the Usage and Cost Analytics API. It is currently a beta API. Its similarly named counterpart, the Usage and Cost API, is the legacy option. Claude Console organizations are still supported on that legacy API, whose endpoints are `/v1/organizations/usage_report/messages` and `/v1/organizations/cost_report`.